# Voice Compared with Tone in the Brand Voice Plugin

Tribe AI's Brand Voice plugin for Claude Cowork includes a skill, guideline-generation, that writes brand guidelines and treats voice and tone as different things.

| | Voice | Tone |
|---|---|---|
| Made up of | Personality, values, "We Are / We Are Not" | Formality, energy, technical depth |
| Behavior | Constant across all content | Flexes by context |

"We Are / We Are Not" is the skill's table of brand attributes paired with their counters. Tone has its own record, the Tone-by-Context Matrix, where every context is rated on the three tone dimensions and given an example phrase. The skill illustrates it with these rows:

| Context | Formality | Energy | Technical Depth | Example |
|---|---|---|---|---|
| Cold outreach | Medium | High | Low | "[example phrase]" |
| Enterprise proposal | High | Medium | High | "[example phrase]" |
| Social media | Low | High | Low | "[example phrase]" |

In this illustration, cold outreach and social media share high energy and low technical depth and differ only in formality. The enterprise proposal is the only one of the three with high technical depth.

Both of the agents that process materials gather evidence about voice and about tone. Documents are delegated to the document-analysis agent, whose extractions include voice attributes and tone guidance, together with messaging themes, terminology and examples. Transcripts are delegated to the conversation-analysis agent, which looks for implicit voice attributes and tone by context, as well as successful language patterns and anti-patterns.